The data manager at a contract testing lab keeps getting complaints that instrument results are awkward to load into the lab's record systems. Every machine arranges its export differently, so each one needs separate handling before the numbers can go anywhere shared.

Easier integration is the purpose of the Instrument Data to Allotrope skill for Claude. The skill turns raw instrument files (CSV, Excel, TXT and similar) into standardized Allotrope Simple Model (ASM) JSON or flattened 2D CSVs, and those outputs are meant to fit more easily into a LIMS (laboratory information management system), an ELN (electronic lab notebook) or a data lake. The data manager installs `instrument-data-to-allotrope` from its ZIP file in Claude.ai or Claude Code, converts each machine's export, and works with one consistent format when connecting results to the lab's systems.